**Q: Someone told me lowering Claude's effort only costs about three points of accuracy. So it's basically free?**

That 3.3-point drop came from one research agent. Across Anthropic's tests, lower effort reduced scores by up to 34 points, depending on the task and the model, so the loss on your workload could be much larger. Effort is a per-request setting on the Claude Platform that trades intelligence for cost, and the savings are real: on long coding tasks, `medium` cost about 30% to 52% less than `high`, and `low` cost about two thirds less. Responses also arrive faster. Run your own tasks at each effort level on the model you use and plot score against spend before changing production.